**The stored-mode exception for `always_awake` and `thread`**

`always_awake` and `thread` are the two Claude Tag reply modes whose availability varies; `always_awake`, for example, might not be available in a given Slack channel. Sending either one to a channel where it's unavailable returns `400`, with one exception. If the channel already stores that same mode, the request isn't refused for availability, even though the mode isn't available there. The exception covers only the mode that the channel holds. This is behavior of the Claude Tag API, in beta for Claude Enterprise organizations only.